The CA limit of an MCP tunnel in Claude Enterprise is 2 certificate authorities (CAs) per tunnel. A CA signs the tunnel's server certificate. The count covers CA certificates that aren't revoked, and expired ones are included in it. At the limit, claude.ai shows "Limit of 2 certificates reached", or setup fails.